**Does belonging to the right organization get a workspace in?**

*Our AWS KMS policy for Anthropic CMEK matches our organization ID and lists a few compartment IDs. An analytics workspace in the same organization isn't on the list. It still works because the org matches, right?*

It doesn't. Once the policy for your customer-managed encryption key (CMEK) is limited to specific workspaces, a workspace whose compartment ID is missing from the `kms:EncryptionContext:anthropic:compartment_uuid` list cannot use the key, even inside your organization. Organization-wide use is how the unmodified setup policy behaves, and the workspace condition narrows it.

To bring the analytics workspace in, copy its compartment ID from the Data retention page in the Claude Console and add it to that list. Do this before you attach the key to the workspace.